**Explainer: signing keys and claims, two separate parts of trusting GitHub**

When a GitHub Actions run presents an identity token to Anthropic through Workload Identity Federation (WIF), two configured resources come into play. The federation issuer describes who signs the tokens, and the federation rule describes which token contents are acceptable for Claude API access.

**The issuer and its keys.** GitHub makes its OIDC discovery document and its JWKS (the key set for its signed tokens) public, which is why discovery mode is the one to choose:

```json
{
  "name": "github-actions",
  "issuer_url": "https://token.actions.githubusercontent.com",
  "jwks": { "type": "discovery" }
}
```

With this registration, Anthropic picks up new keys automatically whenever GitHub rotates them.

**The rule and the claims.** Decoded, a token from a push to `main` looks like this:

```json
{
  "iss": "https://token.actions.githubusercontent.com",
  "sub": "repo:your-org/your-repo:ref:refs/heads/main",
  "aud": "https://api.anthropic.com",
  "repository": "your-org/your-repo",
  "repository_owner": "your-org",
  "ref": "refs/heads/main",
  "sha": "abc123...",
  "workflow": "CI",
  "actor": "octocat",
  "event_name": "push"
}
```

The rule's `match` object is compared against these claims. It holds `subject_prefix` and `audience`, and it can also hold a `claims` object for values beyond `sub`. Writing `"claims": {"repository_owner": "your-org"}` constrains the owner, and `claims.ref` constrains the Git ref.

**Where to enter the values.** One route is the Claude Console: open `platform.claude.com/keys/workload-identity`, click **Connect workload** and choose the **GitHub Actions** tile. That wizard registers the issuer, creates a service account and creates the rule in sequence. The other route is the Admin API, which takes the same issuer and rule values.